`/corporate-legal:matter-workspace switch <slug>` sets the active matter in the corporate-legal plugin from Anthropic's claude-for-legal repository. A slug is the lowercase, hyphenated name of a matter's folder. The skill gives Claude three steps. First, confirm that `matters/<slug>/matter.md` exists, and offer `/corporate-legal:matter-workspace new <slug>` if it does not. Second, edit the `Active matter:` line in the practice-level CLAUDE.md so that it reads `Active matter: <slug>`. Third, display the matter.md summary so the user can confirm that this is the right matter.